Stopping deliveries to a Claude API telemetry destination (an organization's OpenTelemetry export target) comes with a cost: whatever spans are produced during the stop never reach that destination afterward. Repeating the request on a destination that is disabled already leaves its `reason` as it was. To stop deliveries, call the beta endpoint `POST /v1/organizations/telemetry_destinations/{destination_id}` with `state` set to `{"type": "disabled"}`.